**Refresh tokens in a Claude apps gateway**

Refresh tokens let a Claude apps gateway renew a Claude Code developer's session silently. To get one, the gateway requests the `offline_access` scope from the identity provider (IdP) by default. If your IdP requires explicit consent for offline access, configure the OAuth client to allow it. When the IdP disables a user and refuses the next refresh, that user's session ends within `ttl_hours`, the gateway's session time-to-live in hours.